Two hours is the lifetime of the Zoom Video SDK token generated in the Session Join Pattern guide of the partner-built Zoom plugin. The period is counted from an issue time placed 30 seconds before the current Unix time. The Node.js example expresses both values like this:

```javascript
const iat = Math.floor(Date.now() / 1000) - 30;
const exp = iat + 60 * 60 * 2; // 2 hours
```

These become the JWT's `iat` (issued-at) and `exp` (expiry) claims.